**Q: I've never used an AI slide maker before. If I add SlidesGPT to Claude, what's the basic workflow from start to finish?**

The SlidesGPT listing in the Claude marketplace describes three steps. You begin by naming a topic that the presentation should be about. SlidesGPT then generates the presentation slides. At the end, you can export them to PowerPoint. As an example, you might name "the history of coffee" as your topic, let SlidesGPT produce slides on that subject, and then export the result to PowerPoint. In that sequence the first step and the last are yours, and the slide generation in the middle is done by SlidesGPT.